**How `projectEvent` updates meeting state**

`projectEvent`, a TypeScript example in the partner-built Zoom plugin in anthropics/knowledge-work-plugins, turns Zoom webhook events into stored meeting state, held in a `current` object. Two events set the status and two change the participant count, which is floored at zero when someone leaves.

```ts
if (evt.event === 'meeting.started') current.status = 'in_progress';
if (evt.event === 'meeting.ended') current.status = 'ended';
if (evt.event === 'meeting.participant_joined') current.participants += 1;
if (evt.event === 'meeting.participant_left') current.participants = Math.max(0, current.participants - 1);
```